When content is checked for brand voice, the traits and boundaries should come from the user's own brand guidelines. That instruction to Claude appears in the brand-voice-enforcement skill of Tribe AI's Brand Voice plugin. Sample pairs like Direct versus Blunt or aggressive, or Confident versus Arrogant, merely illustrate the format of a "We Are / We Are Not" table in the skill's voice-constant-tone-flexes reference file.